When to start, how much to leave, how much must go, which tools to spare, and whether call parameters are removed: these five questions shape how the Claude API drops old tool results under context editing, which is in beta. No answer to them removes a tool call answered with `status: "running"` or the results belonging to it. The options that answer the questions, in the same order, are `trigger`, `keep`, `clear_at_least`, `exclude_tools` and `clear_tool_inputs`, all set on the `clear_tool_uses_20250919` strategy.